**Hooks and `.mcp.json` in Claude Tag sessions**

Hooks defined in a repository's `.claude/settings.json` and the repository's `.mcp.json` file are two parts of a Claude Code setup that Claude Tag leaves inactive. When Claude clones a granted GitHub repository into a Claude Tag session, those hooks don't run there, and `.mcp.json` is never loaded. This differs from `CLAUDE.md`, `.claude/CLAUDE.md`, `.claude/rules/*.md`, and the skills in `.claude/skills/`, which do load on the turn after the clone finishes.